**From "this looks bad" to a score: the steps of a Code with Claude exercise**

How does a reaction such as "this looks bad" become a number that can be moved? Teaching that is the stated goal of a San Francisco session on eval-driven agent development, listed by Anthropic for Code with Claude. The listing gives the exercise 45 minutes and lays out three steps for attendees.

1. **Build the generator.** Attendees wire up a Managed Agent whose output is slide decks.
2. **Score it.** The agent is scored against SlidesBench. This step is the eval, meaning the evaluation of what the agent produces.
3. **Revise the prompt.** Attendees iterate the prompt, and what fails is the basis for the changes.

Generating, scoring and revising together form an eval loop, and the session description says attendees will leave with a working one as proof that they can move the number.

Slide decks are the output in this exercise, and the description presents them as the difficult case. In its words, "Build better evals" is "the most repeated advice in AI engineering," and the hard part is following that advice when the thing being evaluated is a deck.